**`enforceAvailableModels` in Claude Code**

`enforceAvailableModels` is a Boolean setting that extends the `availableModels` allowlist to the **Default** option in Claude Code's `/model` picker. With the default prefix matching, where a model ID entry also permits later versions that extend it, **Default** can still resolve to a model outside the list. Setting the key to `true` makes a non-empty list apply to **Default** as well. It defaults to `false`, has no effect when `availableModels` is unset or empty, and requires Claude Code v2.1.175 or later.

```json
{
  "availableModels": ["sonnet", "haiku"],
  "enforceAvailableModels": true
}
```